**Q: I saw Midjourney mentioned as a Claude customer and got curious. What does the company actually use Claude for?**

Caleb Kruse, Chief of Staff at Midjourney, answered this in a quotation in Anthropic's September 10, 2024 announcement of the Claude Enterprise plan. Kruse said that Claude had been "an incredible virtual collaborator" for Midjourney and gave the range of uses this way: "We use Claude for everything from summarizing research papers, to doing Q&A with user feedback notes, to iterating on our moderation policies." Kruse added that Midjourney was excited to keep working alongside Claude as it grows and explores new domains.